The Harness plugin for Claude, listed in the Claude marketplace, provides 11 tools for working with the Harness Platform. Every tool name begins with the prefix `harness_`. In the order that the listing gives them, they are:

```
harness_list
harness_get
harness_create
harness_update
harness_delete
harness_execute
harness_search
harness_diagnose
harness_describe
harness_status
harness_schema
```